Prompt caching reached availability without a beta header in the Claude API on December 17, 2024, after starting as a beta feature on August 14, 2024. It works by caching prompt content and reusing it. The announcement described cost reductions of up to 90 percent and latency reductions of up to 80 percent. Both figures are upper bounds, and the price of a cache read differs by model, so no single figure applies to every model.